While reviewing a colleague's integration plan, a systems architect wonders whether one Zoom permission can both look up phone data in sub accounts and change it, or whether reading and editing must be requested separately. Zoom's classic OAuth scope `phone:master` covers both. A scope is a named permission an app requests, and this one is described as "View and manage all sub accounts' Zoom Phone information".

The classic scopes reference in the Zoom plugin of Anthropic's knowledge-work-plugins repository lists its associated APIs. Read operations begin with Get, List or Download, as in Get a user's profile. Write operations begin with Add, Create, Update, Assign or Delete, as in Update a user's profile settings and Delete a phone number. The architect can therefore note in the review that an app holding `phone:master` is associated with destructive calls as well as lookups.